When nobody answers right away at a crisis helpline, high demand may be the cause. Holding on is one choice, and switching channels, such as moving from a phone call to a chat, is another. You can also turn to a different service altogether. For most locations, several alternatives appear in the directory that Claude refers people to, claude.findahelpline.com. Anyone in immediate physical danger should contact emergency services, such as 911 in the US and Canada or 112 in much of Europe.